**Checking my understanding of `anthropic_beta_agent`: to allow URLs from zero custom tools, I need `none`, because an empty `only` list won't be accepted. Correct?**

Correct. In the Anthropic Terraform provider, `web_fetch.url_sources.client_tool_results.only.tools` lists the tools whose results contribute URLs that the web_fetch tool may fetch. The list holds between 1 and 128 entries, each with a different name, and an empty list is rejected. To allow no tool's results, use "none":

```terraform
client_tool_results = { none = {} }
```

The `only` list is for cases where at least one tool should contribute URLs. Every name in it must be a custom tool in the agent's same `tools` array.